# Ticket History: "Make the Claude Email Sorter Better and Cheaper"

**Opened by Tomás.** The prompt behind our Claude email sorter needs work. I would like better results and a smaller bill. Assigning to Hana for prompt changes.

**Hana.** I can't start editing yet, because "better" has no definition and we have no tests. Anthropic's recommended order for Claude prompts puts three things ahead of prompt engineering: a clear definition of success criteria, some way to test empirically against them, and a first draft prompt. We have only the third, which is the prompt already in production.

**Tomás.** Where do we learn to do the first two?

**Hana.** Anthropic's documentation has a page called "Define success criteria and build evaluations". It offers tips and guidance for teams that haven't laid this groundwork. An evaluation, or eval, is a test that measures output against a criterion. For us, one eval could compare Claude's chosen folder with a human label on a set of past emails, and a second could track cost per email.

**Tomás.** Understood. Once those exist, do you rewrite the prompt to bring the cost down?

**Hana.** Possibly, but I would test another option alongside it. On Claude Platform, cost and latency can sometimes be improved more easily by choosing a different model than by changing the prompt. That doesn't hold in every case, and the evals will tell us whether it holds in ours.

**Resolution.** The ticket was split into three:

1. Write success criteria and build evals.
2. Run the current prompt on a different Claude model and compare cost and sorting accuracy.
3. Improve the prompt against the evals, blocked until item 1 is finished.